# Worked Example: The Cost of 750,000 Words on Claude Opus 4.5 and Claude Opus 5.6

A team sends about 750,000 words of input each day, across many requests, to Claude Opus 4.5. It wants an estimate for Claude Opus 5.6, the current Opus model and the recommended replacement. Prices are per MTok, or million tokens.

**Step 1: convert words to tokens.** Models before Claude Opus 4.7, including Opus 4.5, fit about 750k words in 1M tokens. The current tokenizer, introduced with Claude Opus 4.7, fits roughly 555k words (2.5M Unicode characters) in 1M tokens. The same text is therefore about 1M tokens on Opus 4.5 and about 750 ÷ 555 ≈ 1.35M tokens on the current tokenizer.

**Step 2: price uncached input.** Opus 4.5 charges $5 / MTok for input, giving $5.00. Opus 5.6 charges $4 / MTok, giving roughly $5.40. The lower rate does not guarantee a lower bill for identical text. Output rates are $25 and $20 / MTok respectively.

**Step 3: price the text as prompt cache reads.** The read rate varies by model. Opus 4.5 is at 10% of base input, $0.50 / MTok, so $0.50. Opus 5.6 is at 5%, or $0.20 / MTok, so about $0.27. Opus 5.5, Sonnet 5.6 and Sonnet 5.5 also sit at 5%, while Fable 5.2, Mythos 5.2, Fable 5.1 and Mythos 5.1 sit at 2.5%. Writes are priced separately: on Opus 4.5, $6.25 / MTok for a 5-minute cache write and $10 / MTok for a 1-hour one.

**Step 4: consider batching.** The Batch API halves input and output prices, bringing the Opus 4.5 input figure to $2.50.

These word ratios are approximations. Beyond price, Opus 5.6 offers 1M context and 128K max output, against 200K and 64K.